Skiers ask a mountain-trip assistant which lifts are open and whether the pass road has been cleared. Every morning, someone at the company pastes a conditions summary into the prompt, and by noon it is stale.

The web search tool in the Claude API fits this need. Anthropic launched it on May 7, 2025, and it allowed Claude to access up-to-date information from the web. With the tool added to the assistant's requests, Claude could look up current conditions when a skier asked, which replaced the hand-pasted summary.

A related tool came later and does a different job. The web fetch tool, launched in beta on September 10, 2025, let Claude retrieve full content from specified webpages and PDF documents. Web search suited open questions, while web fetch suited a resort page already known by address.